Later Model Context Protocol (MCP) requests can reach a third-party resource server's API because the MCP server already holds tokens for that service, kept securely and tied to the identity of the user. Those tokens come from an earlier exchange: the user went through OAuth directly with the third party's authorization server, and the redirect at the end returned to the MCP server. The MCP 2026-07-28 specification calls this external (third-party) authorization, and it is initiated through URL mode elicitation, a server request that points the user to an external URL.